Store the `enforcement_status` and `enforcement_actions` values you read from each Claude API user profile, then check them against the next listing. That comparison is how you learn that Anthropic opened or ended a restriction or ban on an end customer, and polling is needed because Anthropic sends no webhook events for these changes. Skipping profiles whose timestamp looks unchanged can hide an action, since enforcement changes don't reliably update `updated_at`.